**Since linked billing charges our own Claude Platform organization, our IP allowlist and data retention settings carry over to those requests, don't they?**

They don't. Under linked billing on the Claude Platform (in beta at its November 17, 2026 launch), usage on a third-party platform can be billed to your organization, but the requests run in the third-party platform's organization. Settings in the customer's organization, such as IP allowlists, encryption keys and data retention, therefore don't apply to those requests. The organization that pays and the organization where the request runs are separate things in this arrangement. Linking your organization determines where Anthropic sends the bill when you are the payer, while the request itself stays in the platform's organization.